While writing an internal admin page for a property management company, Aisha needs three buttons for one container of agent memories: view it, change it and remove it. By habit she reaches for PUT or PATCH on the change button.

The Claude API beta reference calls the container a memory store and gives a single store one path, `/anthropic/v1/memory_stores/{memory_store_id}`, with three methods:

```
GET    /anthropic/v1/memory_stores/{memory_store_id}
POST   /anthropic/v1/memory_stores/{memory_store_id}
DELETE /anthropic/v1/memory_stores/{memory_store_id}
```

GET is Retrieve a Memory Store, POST is Update a Memory Store, and DELETE is Delete a Memory Store. Her change button should send POST, since that is the method listed for updates. The identifier in the path matters too: a POST to `/anthropic/v1/memory_stores` with no identifier is the create operation.